**Confirming that an Inference hooks request is authentic**

To check that a request came from Anthropic, a Claude Enterprise organization's AI security server, the service returning Inference hooks verdicts, recomputes an HMAC-SHA256 with the decoded signing secret as key. The input joins two header values and the unmodified body with periods:

```
{webhook-id}.{webhook-timestamp}.{raw body bytes}
```

The server base64-encodes the digest, prefixes it with `v1,`, and compares it in constant time with each candidate received. A single match is enough. The candidates, one or several separated by spaces and each shaped `v1,<base64>`, come from the `webhook-signature` header.